Innovative Solutions is an Amazon Web Services (AWS) Premier Tier Services partner that specializes in AWS AI and machine learning services. Humach, a customer experience solutions provider, partnered with the firm to modernize its operations. According to the Claude case study on Humach, Travis Rehl, CTO at Innovative Solutions, led the implementation of large language model technology from Amazon Bedrock. Bedrock gave access to various LLMs, Claude among them.